Tomasz, a freelance data journalist, has had assistants start building before they understood what he meant, and he has thrown away the results. He wants to make a Claude Code plugin for checking spreadsheets but fears the same thing will happen.

The `/plugin-dev:create-plugin` command, from the plugin-dev toolkit in anthropics/claude-plugins-official, lists asking clarifying questions first among its core principles. It directs Claude to find every ambiguity in four areas: the plugin's purpose, how it is triggered, its scope, and its components. Claude is told to put specific, concrete questions to the user in place of assumptions.

The command also tells Claude to wait for the answers before it proceeds with implementation. Under these instructions, Tomasz's vague request about spreadsheets should produce questions about what he wants checked and when, and building starts only after he replies.